# Code Review: Preparing a Python MCP Server With Handles for Hosting

A pull request proposes hosting this Python MCP (Model Context Protocol) server, which books meeting rooms. The people who use it will not have their own accounts.

```python
import uuid

events = {}

@mcp.tool()
def create_event(name: str) -> dict:
    """Start planning an event. Returns an event_id."""
    event_id = str(uuid.uuid4())
    events[event_id] = {"name": name, "rooms": []}
    return {"event_id": event_id}

@mcp.tool()
def add_room(event_id: str, room_id: int) -> str:
    """Book a room for an event. Needs the event_id from create_event."""
    events[event_id]["rooms"].append(room_id)
    return f"Booked room {room_id}."
```

**Keep: the handle pattern.** The `event_id` is a handle, an ID that Claude receives from `create_event` and passes to `add_room` so the server can find the event. The code creates it, stores the record under it and returns it correctly.

**Change: storage.** The `events = {}` dictionary lives in memory, and everything in it disappears when the server restarts. Running several copies of the server adds a second risk: the call to `add_room` might reach a different copy than the one that ran `create_event`, and that copy has no such event. Move the records into one database that all copies share.

**Change: unknown handles.** `add_room` assumes that the `event_id` exists. When Claude sends a handle that matches nothing or has expired, the server should answer with an error message that says what to do next.

**Keep and extend: protection without accounts.** With no personal accounts, anyone who holds a handle can use it. `uuid.uuid4()` already produces handles that are hard to guess, which is the right choice here. The code sets no time limit on handles, though, and a server without accounts should set one.